Emoji reactions in a Zoom Video SDK for Web app can be built as small JSON messages with a `type` of 'reaction' and an `emoji` field. On the receiving side, `payload.text` is parsed defensively, since non-JSON text may arrive too, and `payload.senderName` identifies who reacted. The transport, per the Zoom plugin in anthropics/knowledge-work-plugins, is the command channel: the `command-channel-message` event for receiving and `client.getCommandClient()` for sending.

```javascript
client.on('command-channel-message', (payload) => {
  try {
    const data = JSON.parse(payload.text);
    if (data.type === 'reaction') {
      console.log(`${payload.senderName} reacted with ${data.emoji}`);
    }
  } catch (e) {
    console.log('Non-JSON message:', payload.text);
  }
});

const commandClient = client.getCommandClient();
await commandClient.send(JSON.stringify({ type: 'reaction', emoji: '👍' }));
```